A game studio's quest generator logs every piece of guidance that its smarter planning model gives the cheaper writing model. After the team limited how often the planner could be asked, the logger began crashing on long quests, because some entries held no guidance.

The studio uses the Claude API's advisor tool (beta), where an executor model consults a higher-intelligence advisor model, and it had set `max_uses`, the cap on consultations per request. When that cap is exceeded, the `content` of the `advisor_tool_result` block is this error object:

```json
{"type": "advisor_tool_result_error", "error_code": "max_uses_exceeded"}
```

The logger should check the `type` of `content` before reading it as advice. Seeing `advisor_tool_result_error` with `max_uses_exceeded` means the request went past its cap. If long quests need more planning, the team can raise `max_uses` in the `advisor_20260301` definition.